Warehouse supervisors follow an inventory-reconciliation agent on small handheld screens. The agent uses Claude Sonnet 5, which posts messages about what it is doing as the long job proceeds. Those messages run to several sentences and mention file names that mean nothing to a supervisor.

Claude Sonnet 5 provides regular user-facing progress updates during long agentic work. When their length or content suits a use case poorly, the fix is in the prompt: describe explicitly what an update should look like, and give examples. The developer could write:

```text
Keep each progress update to one short sentence for a warehouse supervisor. Name the aisle and what you found.
Example: "Aisle 4 checked, two mismatches found."
Example: "Starting aisle 5."
```

The description tells Claude Sonnet 5 the length and audience, while the examples show the wanted form.